**A neighbor's laptop reaches a "local only" port**

At a co-working space, a freelancer tests a résumé-formatting agent in containers on an old workstation. The person at the next desk mentions that the agent server answers from her laptop, although the freelancer never opened it to the network.

The first thing to check is the Docker version. The Docker Compose stack for self-hosted Claude Managed Agents publishes port 8400, where the server takes API requests, on the Docker host's loopback address, `127.0.0.1`. Under some Docker Engine releases before 28.3.3, machines on the host's local network can still reach a port that is published on loopback. The fix is to run Docker Engine 28.3.3 or later.

He should also look for `CMA_PUBLISH_ADDRESS` in the stack's `.env` file. That setting publishes the port on another address, and it is the one to use when outside access is intended.